Fatima writes technical manuals and put together a little script that reads a file Claude Code is working on. It fails whenever the file is not there. The advanced reference of plugin-dev's hook-development skill (anthropics/claude-plugins-official) lists this under uncaught exceptions, a pitfall for hooks, the scripts run on Claude Code events. Its bad example looks like hers:

```bash
# BAD: Script crashes on unexpected input
file_path=$(echo "$input" | jq -r '.tool_input.file_path')
cat "$file_path"  # Fails if file doesn't exist
```

The recommended handling tests for the file first:

```bash
# GOOD: Handles errors gracefully
file_path=$(echo "$input" | jq -r '.tool_input.file_path')
if [ ! -f "$file_path" ]; then
  echo '{"continue": true, "systemMessage": "File not found, skipping check"}' >&2
  exit 0
fi
```

When `[ ! -f "$file_path" ]` finds the file missing, the hook writes a JSON object to stderr with `continue` set to true and a `systemMessage` explaining that the check was skipped. It then exits 0.